**Q: I saw that the Swagger Contract Testing plugin has agents for reviewing and generating pact tests. So that's just two agents?**

There are six. The short description of Swagger Contract Testing in the Claude marketplace highlights reviewing and generating, but the full set of agents is bdct-tester, pact-coverage, pact-generator, pact-implementor, pact-maintainer and pact-reviewer. The two you noticed are pact-reviewer and pact-generator. Of the other four, bdct-tester drives Bi-Directional Contract Testing (BDCT) end-to-end, pact-coverage runs Pact consumer coverage, pact-implementor builds a new Pact client library from scratch, and pact-maintainer handles maintenance of the Pact ecosystem. The name pact-coverage is used twice in the plugin, once for an agent and once for a skill.